`BetaFallbackState` is the Python SDK's state object for client-side fallback, the beta middleware that retries refused Claude requests on other models. It records the model that took over, so later turns skip the model that declined. A developer creates one for each conversation and passes it with every request by making the call inside `with state:`.

```python
from anthropic import Anthropic, BetaFallbackState, BetaRefusalFallbackMiddleware

client = Anthropic(
    middleware=[BetaRefusalFallbackMiddleware([{"model": "claude-opus-4-8"}])],
)
state = BetaFallbackState()

with state:
    response = client.beta.messages.create(
        model="claude-opus-5-5",
        max_tokens=1024,
        messages=[{"role": "user", "content": "How do I prevent buffer overflows in C?"}],
    )
print("Served by", response.model)
```